**A faster MVP with generated prompts**

Significantly less time to build an MVP of a RAG application, together with better output quality, is the result that Anthropic reported for one customer's use of prompt generation. The report came with the May 20, 2024 announcement of the prompt generator in the Anthropic Console, where Claude creates prompt templates from a described goal. The customer was ZoomInfo, a go-to-market platform whose actionable recommendations for customers are made with Claude.